When creating a session by hand in the Console at https://platform.claude.com/, workshop participants choose `cwc-agent` as the agent and `cwc-env` as the environment. Those are the names of the resources that the bootstrap script sets up. The same exercises can be done in a terminal with the `ant` CLI, and participants are told to have both open side by side. This two-track format is used in Anthropic's "Agents that remember" workshop.